**Q: Once someone approves a GitHub issue in the long-horizon coding agent demo, what actually starts the agent, and what stops it?**

Anthropic's riv2025-long-horizon-coding-agent-demo repository has 5 GitHub Actions workflows, and three of them control agent sessions. `issue-poller.yml` runs on a cron schedule every 5 minutes. It polls GitHub for approved issues, detects stale sessions and triggers `agent-builder.yml`. That second workflow runs on `workflow_dispatch`: it checks approval, acquires a lock and invokes an AWS Bedrock AgentCore session via `invoke_agent.py`. Stopping belongs to `stop-agent-on-close.yml`, which fires when an issue is closed and stops the running AgentCore session.